An empty terminal after a hooks-only launch of Claude Code is the normal sign of success, because `--init-only` prints nothing when it works. Evidence that the hooks ran comes from a log instead. Rerun the launch so that it writes to a log file of your choosing, open that file, and find the entries for the Setup and SessionStart hooks. The option that names the log file is `--debug-file`, as in `claude --debug-file <path> --init-only`, where `<path>` is the file's location.